Once the company background and product descriptions are drafted, a support prompt for the Claude API still needs something that shows the ideal exchange with a customer. Anthropic's advice is to write out that ideal as dialogue, four to five times at minimum, and add those dialogues alongside the static content so they steer Claude's replies. A prompt with three dialogues falls short of the recommendation. These written exchanges are the sample "good" interactions, stored as `EXAMPLES` in the Python Acme Insurance chatbot.